**Which account reaches the Claude API?**

Dele manages bookings for a bicycle repair shop and has a Claude Pro plan. His nephew offers to build a small program that sends customer messages to Claude and drafts replies automatically, and asks him for developer access. Dele isn't sure whether his existing login is the right place to look.

The program needs the Claude API, and the account for accessing the Claude API is a Claude Console account. That is a different thing from a Claude account, which is the kind on a free, Pro, Max, Team, or Enterprise plan, like Dele's Pro account.

Dele can have both. He keeps his Pro account and signs in to the Claude Console, preferably with the same email address. Although the address matches, the Console account and the Claude account operate independently.